The few specific points where a developer's own practice departs from general best practices are the ones worth capturing in a verification check. One way to find them, when the check is hard to put into words, is to have Claude supply the best practices and then edit its answer. Delba de Oliveira gave this advice to Claude Code users in a July 22, 2026 article on building verification loops with skills.